# Worked example: turning "don't push to main" into a Claude Code hook

A team's CLAUDE.md says not to push to main. That line is a request, usually followed but never guaranteed, and the team has started long runs that nobody watches. They replace hope with a hook: deterministic code that runs at a fixed point in the agentic loop, so the rule cannot be skipped.

**Registration.** Hooks are registered in a settings file. The team adds a PreToolUse entry for the Bash tool to `.claude/settings.json` and commits it, which shares it with everyone. It has the same shape as this guardrail, with `command` pointing at their own script, made executable with `chmod +x`:

```json
{
  "hooks": {
    "PreToolUse": [
      {
        "matcher": "Bash",
        "hooks": [
          {
            "type": "command",
            "command": "${CLAUDE_PROJECT_DIR}/.claude/hooks/redact-secrets.sh",
            "args": []
          }
        ]
      }
    ]
  }
}
```

**The decision.** When the script detects a push to main, it prints the following JSON and exits zero:

```json
{
  "hookSpecificOutput": {
    "hookEventName": "PreToolUse",
    "permissionDecision": "deny",
    "permissionDecisionReason": "Don't push to main. Open a pull request instead."
  }
}
```

**Why `deny`.** The team compared the values that `permissionDecision` accepts. `allow` lets the call through, which would defeat the rule. `ask` hands the choice back to the user, but they want the push stopped every time rather than reconsidered. `deny` stops the call outright. The remaining value, `defer`, is rarely used and was not relevant: it applies only to non-interactive `-p` runs, where a calling process pauses the tool and resumes it later.